# How to Upload a PDF and Reference It with the Claude Python SDK

This procedure stores a PDF with the Claude Files API and then uses it in a Messages API request. In the code, `client` is the Python SDK client.

**Step 1: upload.** Call `client.files.upload` and give `file` a three-part tuple: the filename, a file object opened in binary mode, and the MIME type. The new file's identifier is on `uploaded.id`.

```python
uploaded = client.files.upload(
    file=("document.pdf", open("/path/to/document.pdf", "rb"), "application/pdf"),
)
file_id = uploaded.id
```

**Step 2: read the response.** The API answers with a file object:

```json
{
  "id": "file_011CNha8iCJcU1wXNR6q4V8w",
  "type": "file",
  "filename": "document.pdf",
  "mime_type": "application/pdf",
  "size_bytes": 1024000,
  "created_at": "2025-01-01T00:00:00Z",
  "downloadable": false,
  "expires_at": null
}
```

Here `expires_at` is `null`, which is a valid value. `downloadable` is `false` because you uploaded this file yourself. Download works only for files that skills or the code execution tool created.

**Step 3: reference the file.** Pass the `id` value as `file_id` in a content block. The Messages API accepts file IDs in `document`, `image` and `container_upload` blocks, and a PDF belongs in `document`.

```python
response = client.messages.create(
    model="claude-opus-5-6",
    max_tokens=1024,
    messages=[
        {
            "role": "user",
            "content": [
                {"type": "text", "text": "Please summarize this document for me."},
                {
                    "type": "document",
                    "source": {"type": "file", "file_id": file_id},
                },
            ],
        }
    ],
)
```

**Step 4: reuse the ID.** The PDF now lives in Anthropic's secure storage. For a second or third question about it, repeat step 3 with the same `file_id` and skip the upload.